After a rebrand, the marketing lead at Samir's agency asked him to retitle their published Claude Code plugin so that people would see "Launch Assistant" rather than the old wording. Samir opened `plugin.json`, ready to edit the `name` field.

The field to change is `displayName`, which sets the label that users see:

```json
{
  "name": "deploy-helper",
  "displayName": "Launch Assistant"
}
```

A published plugin's `name` should never change. Users install, enable, and configure a plugin by `name@marketplace`, and each install is recorded under the name it had at the time. After a rename, people who already installed the plugin lose it. If a rename is unavoidable, a `renames` entry in the marketplace file migrates those installs instead.